Something odd shows up in a construction firm's bid review tool, which runs on `claude-opus-5-6`. Bids exported from a word processor come back with page references, while bids that subcontractors printed, signed and fed through the office copier come back with none. The request code is identical for both.

The difference lies in the files. With the Claude API citations feature, the API extracts a PDF's text and chunks it into sentences, and that text is what gets cited. Claude can't cite images. A PDF that is a scan of a document and has no extractable text therefore can't be cited, even when the `document` block has `"citations": {"enabled": true}`.

The tool needs a version that contains text. That could be the subcontractor's original PDF with text content, or the bid's wording supplied as a plain text document, which is cited by character indices instead of pages.